Code inside a plugin can invoke an MCP tool in Claude Desktop on 3P without anyone approving it, as long as the tool carries no approval lock. To prevent this, an administrator adds a lock for the tool whose `permission` is either `ask` or `blocked`, since both values halt a plugin's own calls. Neither value halts calls to SSH hosts, and hooks are treated differently, with some requiring `allow`. These locks live in the `tools` array of an `orgPluginSettings` entry.